Drafting 12 captions in a general industry register, then rewriting all 12 after the owner says "this doesn't sound like me," is the waste a voice profile prevents. The remedy is to read `../../../shared/voice-profile.md` up front and return to its never-dos ahead of every caption, the later ones included. If the profile is missing, Claude assembles one from the owner's own posts and confirms it before drafting in bulk. Anthropic's social-content-engine skill, in the small-business plugin, sets this order of work.